**Domains and Libraries in the Timebase Atlas Plugin: A Comparison**

The Timebase Atlas plugin on the Claude marketplace works with two kinds of structure. A domain has an ontology, made of entity types, properties, data types and relationships. A library is shared, and holds reusable definitions that several domains import. Each has its own build component.

| | build-domain | build-library |
|---|---|---|
| Target | A Timebase Atlas domain ontology | A shared Timebase Atlas library |
| Action | Designs and builds it end to end | Creates a library or extends one |
| Elements named | Entity types, properties, data types, relationships | Entity types, properties, data types, enumerations, relationships, functions |

The steps listed for build-domain run from interviewing the user to planning, then to getting approval, and then to writing the planned elements with the Atlas MCP tools.

Other components accept either kind of structure. The architect component designs a domain ontology or a shared library, starting from a confirmed domain summary or brief. While designing, it inspects existing domains and libraries over the Atlas MCP tools and reuses library vocabulary. The builder component takes an approved ontology plan or library plan and executes it over the Atlas MCP write tools: it creates the domain or library, adds imports, and defines entity types, enumerations, properties and data types.

For understanding what has already been built, explain-model also handles both. It reads a domain or library and gives a plain-language account of the type hierarchy, what each type carries, how the types relate and which libraries the structure builds on.